**Q: Did the Ruby or Swift MCP SDKs have a built-in "resource not found" code?**

They did not, as of the survey in SEP-2164, the Model Context Protocol proposal created on 2026-01-28. It listed both as N/A. The Ruby SDK left the error to whoever implemented the server, and the Swift SDK had no built-in handler. The other eight SDKs surveyed (TypeScript, Python, C#, Rust, Java, Go, Kotlin and PHP) each shipped with a code.

If you write that error handling yourself in Ruby or Swift, SEP-2164's rule for servers applies: return a JSON-RPC error with code `-32602` (Invalid Params) when the resource does not exist. The survey reflects the SDKs when the proposal was written.